Kwame has just joined a manufacturer's IT team and has been asked to review the company's Claude Enterprise setup. He hesitates to click through the comparison with Anthropic's recommendations, worried that opening it might apply those recommendations to everyone.

It won't. The security center, opened through "Security posture" in Organization settings, is view-only and changes none of the organization's settings. Kwame can read every control, its current value and its status without altering the configuration.

It follows that a control marked Failed, meaning its value doesn't match the recommendation, can't be fixed from inside the security center. The control tells him why the mismatch matters and where to change the setting. If the company decides to follow the recommendation, the edit is made on that setting's own page in Organization settings.